# Troubleshooting the Claude SDK refusal fallback middleware

These entries cover the beta client-side middleware that resends a refused Claude request to fallback models from a configured list.

**The SDK raises an error and nothing reaches the API.**
Check whether the request sets the `fallbacks` parameter. The middleware rejects such a request before sending it. Remove the parameter and keep the entries in the middleware's list.

**The first request failed with an error and no fallback ran.**
This is intended. Retries happen only for responses with `stop_reason: "refusal"`, whatever the refusal's category. Errors on the initial request are returned in the usual way.

**A refusal came back with no retry attempt.**
Confirm that the call is Create a Message and goes through the beta namespace, since all other calls bypass the middleware. In PHP, the Amazon Bedrock (`bedrock-mantle`) and Microsoft Foundry clients have no beta namespace, which leaves writing the retry yourself as the only route. Streaming has its own cases: a refusal partway through a stream that carries no credit token is returned in every SDK.

**Another middleware sees the first request but not the retries.**
Retries travel only through middleware registered later than the fallback middleware, so move the other one after it. Register the fallback middleware itself on the client, so that it receives the request before a cloud platform's client rewrites it.

**The retry returns a 400 error about effort or `speed`.**
The fallback model doesn't support a value inherited from the original request, and the middleware doesn't translate settings. Set a supported value on the entry. Only `thinking: {"type": "between_tools"}` is converted for you: it is sent as `disabled` unless the entry's own `thinking` applies.